**Where a directory plugin's MCP server should write caches and logs**

The user's home folder is a suitable place for the caches and logs of a local MCP server that ships in a Claude Desktop on 3P organization plugin. The server process runs as the user, so that data belongs outside the system-wide `org-plugins/` directory. Data saved in a server's own folder can also disappear: after every launch, Claude Desktop unpacks certain server files afresh and the saved data is lost. The files affected are desktop extensions, in `.mcpb` or `.dxt` format.